**No more choosing between chat and Claude Cowork**

Members of a Claude Enterprise organization used to pick between chat and Claude Cowork. Where the two have been brought together, that choice is gone, whether a member is working on web, desktop, or mobile. Anthropic's name for this combination of chat and Claude Cowork is unified Claude, and the company's changelog reports it as the default for eligible existing Enterprise organizations.